**We own the bucket and created the encryption key, so I assume our engineers can open the Sealed Safety Data from Enterprise Frontier Safeguards and debug with it. Right?**

No. Owning the storage doesn't make that data readable to you. In Enterprise Frontier Safeguards (EFS, Anthropic's beta offering), Sealed Safety Data is made up of prompts, responses, and model reasoning, all encrypted in Anthropic's format. Its purpose is automated safety monitoring, and your team can't read it even when it sits in a bucket in your own cloud account.

If you want prompts and responses that people on your team can read, look at Transcripts, a separate category that Anthropic writes in a readable form.